**Where's the facilitator guide? I expected a separate document alongside the Train the Trainer slides.**

Look inside the deck. In the Claude Academy kit AI Fluency for pK-12 Train the Trainer, the facilitator guide is built into the workshop deck as speaker notes that you can toggle on. Once they are showing, you get talking points and timing slide by slide, so each slide comes with guidance on what to say and how to pace it. The guide is one part of the kit, alongside the ready-to-run deck itself, grade-band exercises, and a learner workbook for the teachers in your session.